**Checking my reading: hookify's sensitive-file example fires on paths with `.env.` in the middle too, not only ones ending in `.env`?**

Correct. The `warn-sensitive-files` example rule in the hookify plugin (anthropics/claude-plugins-official) tests the file path against this regex:

```
\.env$|\.env\.|credentials|secrets
```

It has four alternatives, and any one of them is enough for a match. The first, `\.env$`, matches a path that ends in `.env`, because `$` anchors it to the end. The second, `\.env\.`, matches a path containing `.env.` at any position. The remaining two match a path that contains the word "credentials" or the word "secrets".